`stop_reason` is an object attached to the `session.status_idle` event in Claude Managed Agents. It elaborates on why the session stopped and on what kind of further action the user has to take. In this example its `type` is `requires_action`, and `event_ids` lists an event ID:

```json
"stop_reason": {
  "event_ids": [
    "sevt_123"
  ],
  "type": "requires_action"
}
```

A session idles with `requires_action` when it is blocked on something such as a `user.tool_confirmation` or `user.custom_tool_result` event.